**Does Brian Impact Foundation only use its Claude-based BEES tool to go through applications people have already submitted?**

No, application review is only half of it. Anthropic's customer case study says the Brian Impact Foundation team uses BEES, its Claude-powered Benevolence Enhancing Expert System, for two use cases. One is identifying prospective fellowship candidates, which draws on data that BEES gathers from the open web. The other is reviewing fellowship applications. So the platform serves reviewers whether the person under consideration is a prospective candidate or an applicant.